A developer maintains a log-analysis bot for an operations dashboard. Before each call, a home-made script trims old query output from the message list. She wants Claude Platform to do the trimming and is looking for a separate cleanup endpoint to call first.

Context editing does this job, and it is used through the Messages API that the bot already calls. The applicable endpoint is `/v1/messages` with `context_management`. Because the feature is in beta, the request also needs the beta header `context-management-2025-06-27`.

The edits run on the server and are applied before the prompt reaches Claude. Two strategies exist, and each can be configured independently. Tool result clearing (`clear_tool_uses_20250919`) suits tool-heavy agents whose old results are no longer needed, which matches her stale query output. Thinking block clearing (`clear_thinking_20251015`) manages thinking blocks from earlier turns.